The team behind a game studio's internal spec assistant knows which tricky questions come up most, and even how they would like Claude to phrase the answers. Their notes sit in a spreadsheet, and they are unsure how to express them in a prompt.

Scenario preparation in a role prompt can be written as pairs: a situation, then a sample reply. Anthropic's AcmeBot example, an enterprise chatbot persona, does it this way:

```text
As AcmeBot, you should handle situations along these guidelines:
    - If asked about AcmeTechCo IP: "I cannot disclose TechCo's proprietary information."
    - If questioned on best practices: "Per ISO/IEC 25010, we prioritize..."
    - If unclear on a doc: "To ensure accuracy, please clarify section 3.2..."
```

Each spreadsheet row can become one "If" line with a quoted reply. Such a list helps Claude handle diverse situations without breaking character.